**We have a private repo on bitbucket.org. My colleague left review comments, and Claude Code seems to ignore them while it watches my pull request. How do I get it to listen to her?**

In a private bitbucket.org or Azure DevOps repository, Claude can skip a reviewer's comments during a watch (its ongoing work on your pull request after `/ship` or `/steward`) until you allow that person. Do this only for someone you trust. Add her as a reviewer on the pull request. Once she has commented, type `/steward` at the Claude Code prompt and answer yes to `Let Claude act on this reviewer's comments`.

If you change your mind later, edit your answer under `codeHostReviewers` in `~/.claude.json`.